**Q: New to PR Steward here. When it wants to do something that needs permission, who gets the prompt? Do I have to sit and approve things?**

You don't approve anything, because a request for permission is denied. PR Steward is an agent that works on your team's open GitHub pull requests, each in a cloud session. In an Anthropic-hosted environment, that session is started in auto mode, where a model-based check judges the commands that no permission rule matches. If something in the session does raise a request for permission, the answer is a denial, so the action that needed permission isn't granted. This behavior applies to sessions in an Anthropic-hosted environment, and self-hosted environments are covered separately.